Custom tracking of live preview text is possible in any language with Claude Managed Agents event deltas (beta). Work with the generated event types, store fragments in a temporary map whose key is `(event_id, index)`, and treat the buffered event as the record. That is the manual pattern. An application without special needs can skip the per-block tracking of `index`, spelled `Index` in C# and Go, because every SDK supporting event deltas provides an accumulator helper that does it.